Dwayne builds internal tools for a law firm with several offices. One screen shows how the firm's meeting-room sites are arranged, and another adjusts a site's configuration. He wonders whether one permission serves both screens.

Zoom's granular OAuth scopes, the permission strings listed per API endpoint, treat these as two resources. The Zoom plugin in Anthropic's `knowledge-work-plugins` repository lists the Zoom Rooms location structure under `location_hierarchy` and location settings under `location_settings`:

```
zoom_rooms:read:location_hierarchy:admin     Get Zoom Room location structure
zoom_rooms:update:location_hierarchy:admin   Update Zoom Rooms location structure
zoom_rooms:read:location_settings:admin      Get location settings
zoom_rooms:update:location_settings:admin    Update location settings
```

Each of the four is also listed with `:master` as the suffix. The endpoint names say "structure" while the scope says "hierarchy", which is easy to miss in a search. Dwayne needs the hierarchy scopes for the first screen and the settings scopes for the second.